**How a Claude Code session gets its name**

A Claude Code session can receive a name without the user typing one: after plan mode, Claude names it automatically according to the work in progress. Users who would rather choose the name themselves at the start, for example `auth-refactor`, can pass it on the command line with the `--name` flag:

```
claude --name "auth-refactor"
```